**Why some plugin marketplaces cannot receive uploads**

A plugin marketplace that gets its Plugins by synchronizing from a Git repository connected by its owner is closed to uploads; its content comes from the repository. Marketplaces filled by uploading are a separate kind. In the Claude API's Plugins API for Claude Enterprise organizations, the `source` field tells the two apart: `github`, `gitlab` and `public_git` mark the repository-backed kind, and `manual` marks the uploaded kind.